**Headers for Claude API file metadata GET?**

Besides authentication, the Claude API's Get File Metadata endpoint (`GET /v1/files/{file_id}`) accepts two headers, `anthropic-version` and `anthropic-workspace-id`. Both take a string value and both are optional.

A typical request to `api.anthropic.com` sends the version header along with the bearer token:

```bash
curl https://api.anthropic.com/v1/files/$FILE_ID \
    -H 'anthropic-version: 2026-10-21' \
    -H "Authorization: Bearer $ANTHROPIC_API_KEY"
```

The `anthropic-workspace-id` header shows up in the Claude Platform on AWS form of the same request, where it is written as `-H "anthropic-workspace-id: $ANTHROPIC_AWS_WORKSPACE_ID"`. The example requests for the Claude API, AWS, Google Cloud and Microsoft Foundry all set `anthropic-version` to `2026-10-21`.